Priya is building an internal tool for her company's phone system and keeps guessing which permission strings her Zoom app needs. The Zoom plugin for Claude, found at `partner-built/zoom-plugin` in the anthropics/knowledge-work-plugins GitHub repository, has a lookup file for this. Its OAuth skill includes `skills/oauth/references/granular-scopes.md`, which pairs Zoom API endpoints with their granular OAuth scopes, the permission strings listed for each endpoint. The file cites developers.zoom.us/docs/integrations/oauth-scopes-granular as its origin.

Zoom Phone scopes in the file share one shape: `phone:<action>:<resource>`, with an optional `:admin` or `:master` suffix. In `phone:read:audio:admin`, for example, the action is `read`, the resource is `audio` and the suffix is `:admin`. Priya finds the row for each endpoint that she calls and copies the scope listed beside it.